**What happens to a held call after I leave the loop?**

*I deferred a call with `runner.defer_tool_call()` in the eager, streaming tool runner of the Anthropic Python SDK, then hit `break`. It's discarded for good, yes?*

Not necessarily. The outcome depends on how the conversation continues:

- A new runner on the same thread (the message thread where the runner keeps its conversation by default) gives the call an error result. This is the only path that does so.
- `runner.until_done()`, which resumes the same runner, runs the call.
- A runner that you give the `resumption` token (beta) also runs it.

One exception applies when the reply stopped at `max_tokens` or `server_timeout`. In that case `until_done()` only stops holding the call, and the next runner on the thread runs it.